**Should I wrap my stream in retry logic in case a fallback model's request fails?**

*Python, two entries in my list.*

Moving to the next entry is already handled. On streaming requests, `BetaRefusalFallbackMiddleware` (client-side refusal fallback, beta, Claude Python SDK) skips a fallback request that fails and moves the refusal's credit token to the next entry in your list. The other SDKs that have the middleware do the same when streaming.

If every entry fails, you get the refusal, so your code should handle `stop_reason: "refusal"` on the stream. Two related cases work differently. An error on the first request comes back as usual, with no fallback. And on non-streaming Python calls, an error from a retry is raised instead of skipped.